Five skills make up the wflow.com plugin in the Claude marketplace, and each one handles a different job. Users and roles belong to `user-management`, and approval templates belong to `approval-paths`. Outgoing invoices from other systems come in through `issued-invoices-import`, while `missing-recurring-invoices` looks for regular received invoices that are missing for a month. Event-history PDFs come from `audit-trail`. The plugin that bundles all five is Wflow.